**Is `echo` a built-in endpoint of the MCP tunnel proxy? And what is `hello-mcp`?**

Nothing about it is built in. In the reference proxy config for MCP tunnels on Claude Platform (research preview), `echo: http://hello-mcp:9000` is an ordinary route that points to the optional sample MCP server. The name `hello-mcp` is a service that you append to `docker-compose.yaml` yourself, with the sample's `hello_server.py` saved in `mcp-tunnel/`:

```bash
cat >> docker-compose.yaml <<'EOF'

  hello-mcp:
    image: python:3.13-slim
    working_dir: /app
    volumes:
      - ./hello_server.py:/app/hello_server.py:ro
    command: sh -c "pip install --quiet mcp && python hello_server.py"
    restart: unless-stopped
EOF
```

For your own MCP servers, replace the `echo` entry under `routes` in `config/mcp-proxy.yaml`, or add more subdomain-to-URL entries alongside it.